An eval is a fixed set of test questions with known right answers, run against Claude and scored. For developers using tools with the Claude Messages API, it shows whether new tool definitions are better. In an eval for tool selection, each question is labeled with the right tool calls, and the same questions are run once with each set of tools. A Claude Academy example uses 30 questions that an employee would ask.